**On the Claude API I turn on fast mode with `speed: "fast"`. I figured Microsoft Foundry works identically for Claude Fable 5.2, so I copied the request over. Correct?**

No, Claude in Microsoft Foundry handles it differently. There, fast mode for Claude Fable 5.2 has its own model ID, so you select it by choosing a deployment instead of setting a request parameter. Make two changes to the copied request: remove `speed: "fast"`, and send it to a `claude-fable-5-2-fast` deployment. Foundry supports fast mode for Claude Fable 5.2 on deployments hosted on Anthropic, so confirm that yours uses that hosting option.